A game studio's build engineer, Soo-ah, is happy for her agent to look through log files all night unattended. Shell commands are different: she wants a person to say yes before any of them runs.

Each built-in tool override in Managed Agents takes an optional `permission_policy`, which controls whether calls are auto-approved or need confirmation. `{"type": "always_allow"}` approves calls automatically without user confirmation. `{"type": "always_ask"}` requires user confirmation before execution. `{"type": "auto"}` lets the server decide each call individually.

Overrides sit in the `configs` array of the built-in toolset:

```json
{
  "type": "agent_toolset_20260401",
  "configs": [
    {"name": "read", "permission_policy": {"type": "always_allow"}},
    {"name": "bash", "permission_policy": {"type": "always_ask"}}
  ]
}
```

Soo-ah places this entry in `tools` when calling the Claude API's Create Agent endpoint (`POST /v1/agents`). It is in beta, so the `anthropic-beta` header must contain `managed-agents-2026-04-01`.